**Q: Which library does the claude-agent-sdk-demos xlsx skill use for reading and exploring spreadsheet data, and how do I get every sheet?**

The `xlsx` skill in Anthropic's Excel demo recommends pandas for data analysis, visualization and basic operations. `pd.read_excel` loads only the first sheet by default. Passing `sheet_name=None` returns all sheets as a dict.

```python
import pandas as pd

df = pd.read_excel('file.xlsx')
all_sheets = pd.read_excel('file.xlsx', sheet_name=None)

df.head()
df.info()
df.describe()

df.to_excel('output.xlsx', index=False)
```

Of the three inspection calls, `df.head()` previews the data, `df.info()` gives column info and `df.describe()` gives statistics. The final line writes the data to an Excel file.